**Reading Claude's answer fails once thinking appears**

Code that assumes the answer sits first in a Claude API response breaks on responses that contain thinking. Those responses open with a `thinking` block, which lacks a `text` field, so a lookup such as `response["content"][0]["text"]` in Python has nothing to read. Position is the wrong thing to rely on. Loop over the content and keep only the blocks that hold answer text, identified by the `type` field. Here `response` is the parsed JSON body:

```python
for block in response["content"]:
    if block["type"] == "text":
        print(block["text"])
```